After a reorganization merged three departments, Wei found that his company's Anthropic organization still held team groupings that nobody used. He plans a Rust cleanup script that shows what exists and removes the leftovers.

Two methods on the beta resource `client.beta().organization().rbac_groups()` in the Anthropic Rust SDK do this for RBAC (role-based access control) groups:

```rust
// l: RbacGroupListParams, d: RbacGroupDeleteParams
client.beta().organization().rbac_groups().list(l).await
client.beta().organization().rbac_groups().delete(d).await
```

The `list` call takes `RbacGroupListParams`, sends `GET /v1/organizations/rbac_groups` and returns `Page<BetaRbacGroup>`. The `delete` call takes `RbacGroupDeleteParams` and sends `DELETE /v1/organizations/rbac_groups/{rbac_group_id}`. Its awaited result is a `BetaDeletedRbacGroup`, a different type from the `BetaRbacGroup` items in the listing, so Wei's script handles the two separately.